**SNOMED CT mapping for clinical-note-extract's assertion axes? Need the attribute IDs.**

According to the assertion-classes reference of the clinical-note-extract skill, in Anthropic's anthropics/healthcare repository, the assertion model maps directly to SNOMED CT situation-with-explicit-context attributes. The skill records a finding's relationship to the patient on three independent axes named `presence`, `temporality` and `experiencer`, and the reference lists three attributes for them:

- 408729009 finding context
- 408731000 temporal context
- 408732007 subject relationship context

In the skill, `presence` covers negation and hedging, `temporality` covers current, past and hypothetical findings, and `experiencer` covers whether a finding belongs to the patient, a relative or someone else.